Rukmini runs the backend for a recipe-sharing app, and one of her team's Claude API keys is making calls that nobody can account for. She wants those calls to stop right now, but she may need the key back once she finds the cause, so she wants a switch that can be flipped in both directions.

The Disable API Key endpoint of the Claude API does this. A `POST` to `/v1/organizations/api_keys/{api_key_id}/disable` turns the key off until it is enabled again. Its `status` becomes `inactive`, and any request that uses the key is refused. That refusal covers her app's legitimate traffic on the same key too, so those calls also fail until the key is enabled again.

```
POST /v1/organizations/api_keys/{api_key_id}/disable
```